**`async_tools` in `anthropic_beta_deployments`**

`async_tools` is a read-only attribute on each deployment listed by the `anthropic_beta_deployments` data source of the Anthropic Terraform provider. It shows whether the agent can keep working and respond to messages while its tool calls run. The setting applies to each session created from the Claude Managed Agents deployment, and the attribute has two variants, `enabled` and `disabled`.

```hcl
data "anthropic_beta_deployments" "all" {}

output "async_tools" {
  value = data.anthropic_beta_deployments.all.items[*].async_tools
}
```